**Q: The name I want for my custom skill is already taken by an older upload of mine on the Claude API. Options?**

There are three, as listed in the Claude Cookbook custom Skills tutorial (October 15, 2025). The conflict arises because custom skills cannot share a display title, which is the `display_name` passed to `client.skills.create` in the Anthropic Python SDK.

1. **Delete the existing skill** with `client.skills.delete(skill_id)`. This clean-slate approach is recommended for testing, but it also deletes all versions of that skill.
2. **Use a different display title.** Adding a timestamp or a version number to the name avoids the duplicate.
3. **Update the existing skill with a new version** instead of creating another skill.

The second option looks like this:

```python
skill = client.skills.create(
    display_name="My Skill v2",
    files=files_from_dir("path/to/skill")
)
```